**Which feature stops a model switch from billing the cache twice?**

Moving a refused conversation to a second Claude model raises a cost question, because the developer has already paid once to cache that conversation. Claude Platform has a beta feature for this case: the request that one model refused is retried on another, and caching the conversation isn't charged twice. It is called fallback credit, and a developer turns it on with the beta header `fallback-credit-2026-07-01`. The beta is offered on the Claude API, Amazon Bedrock, Claude Platform on AWS, Claude Models on Google Cloud and Microsoft Foundry.